Requiring that a list in Claude's structured output (a response that follows a JSON schema) is not empty is something the API can enforce for PHP developers. A lower bound on array length is API-enforced, that is, sent in the schema, for 0 or 1 and no other value. In the Anthropic PHP SDK the bound is written as `minItems` on the `#[Constrained]` attribute.

```php
class Profile implements StructuredOutputModel
{
    use StructuredOutputModelTrait;

    #[Constrained(itemClass: Address::class, minItems: 1)]
    public array $addresses;
}
```